**Q: Which metrics show whether having Claude check its own work is paying off?**

Claude Academy's AI-native SDLC playbook measures the feedback loop, in which Claude verifies its work with tests, a build, or a screenshot diff, with one leading indicator and two lagging ones.

The leading indicator is the first-pass CI success rate for agent-written changes, which the CI system already supports.

The first lagging indicator is review time per pull request (PR), taken from the PR metadata. It should fall once the tests catch what reviewers used to catch. The second is the change failure rate, which comes from an incident tracker.